**`/contact_center/users` and single user profiles**

The path `/contact_center/users` in the Zoom Contact Center API lists user profiles when called with GET, under the short operation ID `users`. Called with POST, it creates one user's profile as `createUser`. A specific profile is addressed by appending its `userId`, where GET reads it, PATCH updates it and DELETE deletes it. The Zoom plugin's inventory records these operations under the Users tag:

```
GET    /contact_center/users           users
POST   /contact_center/users           createUser
GET    /contact_center/users/{userId}  userGet
PATCH  /contact_center/users/{userId}  userUpdate
DELETE /contact_center/users/{userId}  userDelete
```